Yuki administers the tracing backend for an online retailer. On the day that the data team ran a huge Message Batch, she counted fewer traces for it than there were requests, while the traces for live customer chats looked complete.

The Claude API's drop order explains the pattern. The API emits an OpenTelemetry span named `anthropic.messages.create` when it processes a request in a Message Batch, so a large batch can send many spans. If the destination that receives them can't keep up, the API drops these batch request spans before the spans for other requests.

A missing span is therefore not evidence that a batch request failed. Yuki tells the data team to check the batch's results, which have each request's outcome. For batches that need no tracing, the create request can carry a `traceparent` header with the sampled flag off.